**Q: Our GitHub Actions jobs and Kubernetes pods each hold a Claude API key that never expires. Can they authenticate without a static key?**

They can, with Workload Identity Federation, launched May 4, 2026. A workload authenticates to the Claude API with a short-lived OIDC token issued by your own identity provider, replacing the long-lived static API key.

GitHub Actions and Kubernetes are both supported providers, along with AWS IAM, Google Cloud, Microsoft Entra ID, Okta, SPIFFE, and more.

Setup happens in the Claude Console, where you configure the issuers and the federation rules. After that, the SDK takes care of exchanging tokens and refreshing them automatically, so your jobs and pods don't need their own code for either step.